**Why one request can hide an attack**

According to Anthropic, a sophisticated attack is generally spread over multiple queries, so a single request, viewed in isolation, might appear harmless. This matters for customers on legacy zero data retention (ZDR), because their protection comes from safeguards that work request by request, assessing in real time whether each one might cause harm. Anthropic calls those real-time safeguards Claude's classifiers, and it raised this point when announcing Enterprise Frontier Safeguards (EFS).